**`Anthropic()` and `MODEL_NAME` in the Claude Cookbook SQL notebook**

`client = Anthropic()` creates the Claude API client in the Claude Cookbook notebook "How to make SQL queries with Claude", and `MODEL_NAME` holds the model that every request uses, `claude-opus-5-5`. The Python setup installs the `anthropic` package, imports `sqlite3` for the test database, and imports the `Anthropic` class from the SDK:

```python
%pip install anthropic
```

```python
import sqlite3
from anthropic import Anthropic

client = Anthropic()
MODEL_NAME = "claude-opus-5-5"
```